**Q:** Zoom Video SDK, Windows, C++. What should the handler that subscribes to participants' video look like?

**A:** Handle `onUserVideoStatusChanged`, loop over the user list it delivers, and subscribe only the users whose video is on. The Zoom plugin in Anthropic's knowledge-work-plugins repository gives this as the correct pattern:

```cpp
void onUserVideoStatusChanged(..., userList) {
    for (auto user : userList) {
        if (user->GetVideoPipe()->getVideoStatus().isOn) {
            user->GetVideoCanvas()->subscribeWithView(hwnd, ...);  // Works!
        }
    }
}
```

Two objects on the user are involved. The status check goes through the video pipe, `user->GetVideoPipe()->getVideoStatus().isOn`. The subscription goes through the video canvas, which has the SDK render into the window handle `hwnd`. A user whose `isOn` is false is skipped.